The exit meeting for a warehouse worker is booked for tomorrow morning. During the review, it comes out that he called the ethics hotline recently. His HR partner asks whether she can hold the meeting and brief legal afterward.

Under the termination-review skill in the employment-legal plugin, from Anthropic's anthropics/claude-for-legal repository, the order is the reverse. A recent complaint is one of the skill's high-risk flags, the warning signs of a possible claim. If any such flag fires, the skill tells Claude to escalate according to the table in the plugin's configuration, `~/.claude/plugins/config/claude-for-legal/employment-legal/CLAUDE.md`, and not to proceed without sign-off.

The skill is blunt about timing: escalation comes before the termination proceeds. "Not after. Before." The checklist exists to catch risky terminations before the decision is final.